Late in the month, match recaps stop appearing in an amateur football league's app. The volunteer developer sees HTTP 429 responses from the Claude API, assumes congestion, and wraps the call in a loop that tries again with longer and longer pauses. Hours later, every attempt has still failed.

Waiting longer between attempts cannot fix this 429, because the league's organization has reached its monthly spend cap, the most that its usage tier lets it spend on the API in a calendar month. The response uses the error type `rate_limit_error` but carries no `retry-after` header. Manual retries fail until access resumes, and so do the SDK's automatic retries.

The loop should stop when, on the Messages API, `error.details.error_code` equals `enforced_spend_limit_reached`. Usage resumes at 00:00 UTC on the first day of the next month, or sooner if the organization moves to a higher tier.